**Tidying the tool list of a volunteer translation project**

An open-source translation project runs a helper on `claude-sonnet-5-6` that handles code changes on GitHub and notifies volunteers on Slack. Its list of functions has become long and hard to tell apart. Two design practices for Claude API tool definitions reduce that ambiguity.

The first is consolidation. Separate tools such as `create_pr`, `review_pr` and `merge_pr` become a single tool with an `action` parameter, because fewer, more capable tools are easier for Claude to navigate.

```json
"action": {
  "type": "string",
  "enum": ["create", "review", "merge"],
  "description": "The pull request operation to perform"
}
```

The second is namespacing. When tools span several services or resources, each name gets its service as a prefix, as in `github_list_prs` and `slack_send_message`. Selection then stays unambiguous as the library grows. The prefixes are especially important if the project uses tool search.